**Q: Having just rewritten the code that saves my traces, I'd like to validate the output before bothering with HTML. Options?**

Run the full report viewer with `--check`. For a flow in the claude-api skill's `/claude-api hillclimb` workflow, the form is:

```
build-report.mjs <flow> --check
```

It flags the common trace-format mistakes and skips rendering. The script lives at `shared/evals/report/build-report.mjs`, relative to the skill's base directory, and runs with `node` or `bun`.

The flag is a full-viewer feature. If you only have `build-report-lite.mjs`, check by hand instead: open a trace file linked from the report and confirm that it is a JSON list of `{role, content}` turns.